Tomasz tracks the accounts for his team's backend jobs in a spreadsheet that is always out of date. He would rather have a Rust program create, inspect and retire those entries directly in the Anthropic organization.

In the Anthropic Rust SDK, the organization's service accounts are managed through `client.organization().service_accounts()`, which has five methods. `create(ServiceAccountCreateParams)` sends `POST /v1/organizations/service_accounts`, and `list(ServiceAccountListParams)` sends `GET` to the same path. For one account at `/v1/organizations/service_accounts/{service_account_id}`, `retrieve(ServiceAccountRetrieveParams)` sends `GET` and `update(ServiceAccountUpdateParams)` sends `POST`. The fifth, `archive(ServiceAccountArchiveParams)`, sends `POST /v1/organizations/service_accounts/{service_account_id}/archive`.

To replace the spreadsheet, Tomasz awaits `list`, which returns `Page<ServiceAccount>`. Awaiting `create`, `retrieve`, `update` or `archive` returns one `ServiceAccount`.